# How to migrate beta user profiles code to Anthropic Java SDK 3.18.0

Version 3.18.0 (2026-12-07) of the Anthropic Java SDK reshaped the beta user profiles resource. It stopped sending a beta value by default and took on the fields of the generally available resource, plus `policy_attestations`. The enrollment URL method was kept. Code written for an earlier version can be updated in four steps.

1. **Replace the removed fields.** Three fields, along with the type of `trust_grants`, were removed:

| Removed | Use instead |
|---|---|
| `trust_grants` | `programs` |
| `external_id` | `external_user_details.reference_id` |
| `external_user_onboarded_at` | `external_user_details.onboarded_at` |

2. **Stop passing the old beta values.** A request with `user-profiles-2026-08-18` or `user-profiles-2026-09-04` gets that older format back, and the SDK's types do not describe it.

3. **Pass the attestation beta where it is needed.** Reading or writing `policy_attestations` required the beta value `platform-efs-attestation-2026-11-05`. Each value was an object, and null withdrew it.

4. **Adopt the additions that apply.** Besides `policy_attestations` and `programs`, the release added `enforcement_status`, `enforcement_actions`, a filter on enforcement status for listing, and eligibility list methods (list, retrieve and download) with typed errors. Those methods sent `platform-efs-attestation-2026-11-05` themselves, so a caller did not have to add it to them.